**`slack_channel_id` on List Slack Channels**

The `slack_channel_id` parameter turns the Claude Tag API's List Slack Channels endpoint (beta) into a single-channel lookup keyed on Slack's own identifiers.

```
GET /v1/organizations/claude_tag/slack_channels
```

When it is passed, the response's `data` holds the matching channel. If that channel has not been set up for Claude Tag, `data` is empty. The `limit` and `page` parameters are ignored on such a request.